Marcus handles support for a reporting tool and has rough notes about charts that fail to load in one browser. He wonders which details matter before those notes can become a customer-facing page.

The first step of the `/kb-article` skill, part of Anthropic's customer-support plugin, answers that. It tells Claude to parse the input and identify five things. These are what the problem was (the original issue, question, or error), what the solution was (the resolution, workaround, or answer), who it affects (user type, plan level, or configuration), how common it is (one-off or recurring), and which article type fits best. The five types are how-to, troubleshooting, FAQ, known issue, and reference. The type matters because the draft follows that type's template. Marcus could begin with input like one of the skill's own examples:

```
/kb-article Known issue: dashboard charts not loading on Safari 16
```